Marketing, ops, and IT teams have 30+ prebuilt agents to start with on the work management platform Asana. Feedback from the team is what these agents learn from, according to Asana's Claude Marketplace listing, which claims that each workflow therefore begins smarter than the one before it. The listing presents them under the heading "Ready-to-go AI Teammates."